**Block `index` in Resumable Messages streams**

`index` numbers the content blocks of one streamed response, and in Resumable Messages (a Claude API beta) every response starts at 0. A block that had `index` 1 in the paused stream can therefore return with `index` 0 in the resuming stream:

```sse
event: content_block_start
data: {"type": "content_block_start", "index": 0, "content_block": {"type": "text", "text": ""}}
```

Build each response's blocks separately and from every delta. That includes deltas with `"replayed": true`, which repeat output that the paused response already returned.